**Anchor links to an artifact's views**

An anchor link points to one view of a Claude Code artifact, the live page a session publishes to claude.ai. It applies when the page has several views, such as tabs or sections. Each such link consists of the artifact's normal link with an anchor added at the end, for example `#overview`. You get the links by asking Claude:

```text
Give me a link to each tab of the deploy failures dashboard.
```